During a cleanup week at a travel startup, several old keys for signing requests disappeared. Mei, a backend developer, now finds a key's name in a configuration file and cannot tell whether it was among the ones thrown away.

The Claude Compliance API can settle it. Its activity feed, `GET /v1/compliance/activities`, logs `platform_signing_key_deleted` when a signing key is permanently deleted.

```
GET /v1/compliance/activities?activity_types[]=platform_signing_key_deleted
```

Each record describes the deleted key with `key_name`, `signing_key_id` (its tagged ID), `algorithm` and `key_backing_type`, which is `IN_MEMORY` or `CLOUD_KMS`. Mei compares the name from her configuration file with `key_name`, and the record's `actor` field shows what performed the deletion. Before concluding that her key is not on the list, she pages until `has_more` is `false`, because a page can be short while more activities remain.